Bringing a second practice group onto Claude usually takes less time than bringing on the first. Reuse explains this: where two practice areas do structurally similar work, a skill made for one can be adapted for the other, as with employment contract review and commercial contract review, whose workflows have most of their structure in common. Anthropic's Claude for legal adoption roadmap describes this effect, in its Scale phase, as skills compounding across teams.